**Q: We have a mix of old C, VB6 and Perl around the company, and I'm new to all this. Does Anthropic suggest what languages teams usually move those to?**

A: Anthropic's Code Modernization Playbook gives an example for each of the three. Banks can migrate transaction processing systems from C to Java, which enables cloud deployment. VB6 applications can become C#/.NET implementations that support web interfaces. Data processing pipelines can move from Perl scripts to Python frameworks that integrate with modern data science tools. The playbook calls this use case language migration, and it claims that organizations using agentic coding tools can carry out such complex migrations while preserving business logic and gaining the benefits of a modern language.